To quantify, where possible, the business impact of an issue being escalated, a support team can answer six sets of questions. How many customers or users are affected, and is the number growing (Breadth)? Are they blocked or inconvenienced (Depth)? How long has it lasted, and when does it turn critical (Duration)? What annual recurring revenue is at risk, and are pending deals affected (Revenue)? Could it become public, or is a reference customer involved (Reputation)? Are service level agreements being breached, or do contractual obligations apply (Contractual)? These dimensions come from the customer-escalation skill in Anthropic's customer-support plugin (anthropics/knowledge-work-plugins repository).